**Q: What happens when someone calls my MCP tool with bad arguments, say a search string that's too short?**

In v2 of the MCP TypeScript SDK, your handler never sees them. Arguments are checked against the tool's `inputSchema`, its Zod input schema, before the handler runs. When they fail, the client gets a result marked `isError: true` instead. The Node/TypeScript v2 guide in Anthropic's mcp-builder skill shows a `query` field declared with `z.string().min(2).max(200)` and gives this example of the resulting text, which names the tool, the argument and the broken rule:

```
Input validation error: Invalid arguments for tool example_search_users: query: Too small: expected string to have >=2 characters
```